Lucía coordinates wedding flowers and relies on Claude for Android all day to text drivers, add venue visits to her calendar and time her arrangements. This afternoon things feel generally off: a card fails to appear here, an action stalls there, and she can't tie it to one app.

For issues with Claude's Android app connections, which cover messaging, email, calendar, alarms, timers, location and maps, there are two general fixes. One is restarting Claude for Android. The other is updating the app to the latest version from the Google Play Store. Lucía can try either without first working out which feature is at fault. The same two steps apply to problems with Health Connect, Android's health and fitness data platform, which Claude supports in beta for US users on Pro, Max, and Ultra plans with Android 14 or later.